`client = Anthropic()` creates a working synchronous client in the Anthropic Python SDK even though no key is passed. The `api_key` argument defaults to the value of the `ANTHROPIC_API_KEY` environment variable, so it can be omitted when that variable holds the key. The two clients below therefore get their key from the same place.

```python
import os
from anthropic import Anthropic

short_form = Anthropic()
long_form = Anthropic(api_key=os.environ.get("ANTHROPIC_API_KEY"))
```